Eight phases make up the implementation workflow that Anthropic offers for bringing Zero Trust (trust nothing, verify everything, assume breach has already occurred) to autonomous AI agents. The areas it spans are identity, access scoping, sandboxing, input and output controls, and memory safeguards. The workflow is one component of the guide "Zero Trust for AI agents," which Anthropic dated May 27, 2026.